A cell culture scientist has a spreadsheet from her counter, and one column holds a percentage that was worked out from two other columns rather than read by the instrument. She is converting the file to a standard format and wonders where that number belongs.

The field classification guide of the instrument-data-to-allotrope skill, part of the Bio-Research plugin in the anthropics/knowledge-work-plugins repository, has a rule for this. When converting to the Allotrope Simple Model (ASM), a value computed from other measurements in the same analysis goes in `calculated-data-aggregate-document`. Direct readings that were not computed from other values go in `measurement-document` instead. The guide also asks for a `calculation-description` when possible. For her viability percentage, that description could read "viable cells / total cells * 100", the wording in the guide's own example.